**After a cleanup, I removed a rarely used deferred tool from my `tools` array, and now the Claude API returns a 400 saying a tool reference wasn't found. I thought deferred tools were optional to send?**

They aren't optional. `defer_loading` controls what enters the context window, not what your request contains. When a `tool_reference` block names a tool that's missing from `tools`, you get an `invalid_request_error` with a message such as "Tool reference 'unknown_tool' not found in available tools".

Fix it by giving every tool that tool search could discover a complete definition in the array:

```json
{
  "name": "my_tool",
  "description": "Full description here",
  "input_schema": {
    "type": "object"
  },
  "defer_loading": true
}
```

The API needs these definitions server-side to run the search and to expand references.